Ready-made test steps for four control areas, namely revenue recognition, procure to pay, financial close and IT general controls (ITGC), are written into one stage of a SOX compliance testing workflow. Claude is instructed to provide the pre-built template that fits the control area being tested. That stage is step 5, Provide Common Control Templates, in the sox-testing skill of the finance plugin published in Anthropic's knowledge-work-plugins repository on GitHub. Qualified financial professionals should review the resulting workpapers before they go into audit documentation, since the skill offers no audit or legal advice.